**Questions and Answers: The `claude mcp add` Command for Asana**

*What command adds Asana's V2 MCP server to Claude Code?*

The Asana plugin's manual setup uses this one, where `YOUR_CLIENT_ID` is replaced with the Client ID of the user's Asana OAuth app:

```bash
claude mcp add --transport http \
  --client-id YOUR_CLIENT_ID --client-secret \
  --callback-port 8080 \
  asana https://mcp.asana.com/v2/mcp
```

*Where should it be run?*

It belongs in the terminal and should not be run inside a Claude prompt, because the Client Secret is typed at a hidden prompt.

*Why does `--client-secret` have nothing after it?*

According to the plugin's README, giving the option no value makes Claude Code prompt for the secret and store it securely in the OS keychain, never on disk.

*What does `--callback-port 8080` correspond to?*

It must match the port in the redirect URL registered with the Asana app, `http://localhost:8080/callback`. That address is Claude Code's local OAuth callback. It points to `localhost` by design, since Claude Code runs on the user's machine and picks up the authorization code on a local listener.

*How is the secret entered again after an `invalid_client` error?*

First double-check the Client ID. Then run `claude mcp remove asana` and repeat the add command above, which prompts for the Client Secret once more.